**Q: `$ANTHROPIC_WORK_SECRET` is empty inside my `--on-work` hook. Bug in the `ant` CLI?**

No, that's expected. For self-hosted Claude Managed Agents, `ant beta:worker poll --on-work` doesn't set `ANTHROPIC_WORK_SECRET` for the script it spawns. The secret, which is the per-session credential used by the worker in the sandbox, arrives inside the work-item JSON on the script's stdin. Extract it yourself:

```bash
work_json=$(cat)
ANTHROPIC_WORK_SECRET=$(printf '%s' "$work_json" | jq -r '.secret // empty')
```

Then pass that variable into the container you start for this session, and into no other. Never log it, which also means not echoing `work_json`, because the raw JSON carries the same value.